The office manager of an architecture studio wants to hook the firm's work apps up to Claude once for everyone. Before proposing it to the partners, he needs to know whether their plan covers it and whether it's a finished feature.

The feature is Enterprise-managed auth, which lets an admin authorize a connector once for the entire organization. Despite its name, it is available on both the Team and Enterprise plans of Claude, so a studio on Team qualifies. Its two options are at different stages. IdP-managed auth, where the organization's identity provider (IdP) signs users into the connector, is generally available. Claude-issued auth, where Claude itself signs the sign-in without an identity provider, is in beta. His proposal should say which option the studio would use and label Claude-issued auth as beta.